# Choosing a Browser Restriction for Claude Desktop

The Browser pane in Claude Desktop's Code tab previews a running app and opens external sites. Three managed settings limit browsing or scripts, and they differ in whom they affect.

**To keep Claude off external pages while people browse freely,** set `browserExternalPageTools` to `"disabled"`. Claude loses the tools for reading or acting on external pages, users still visit those sites by hand, and local dev server previews in the Code tab carry on. The effect is wider in Cowork and chat, where Claude's tools stop working on pages in the built-in browser, localhost included.

**To block external sites for everyone,** set `disableBrowserExternalNavigation` to `true`. Neither users nor Claude can reach them, though Code tab localhost previews load. Cowork and chat lose the built-in browser. HTML files that users open in SSH and WSL sessions also stop running scripts, which in the file pane takes Claude Desktop v7.37095.0 or later.

**To stop only those scripts,** set `disableRemotePreviewScripts` to `true`. External browsing stays on. Desktop doesn't take this key from the remote machine or the WSL distribution. It needs v5.1231.0 or later for the Browser pane and v7.37095.0 or later for the file pane.

Both boolean keys require the JSON boolean; the string `"true"` is ignored.

**To make the restriction hold on a computer,** place it in that computer's highest-ranked MDM (device management) policy or managed settings file. The feature then remains off even when server-managed settings allow it or omit the key. The first two keys, and `disableMobileSimulatorTools`, behave this way from v4.4212.0; `disableRemotePreviewScripts` does from v5.1231.0 for the Browser pane. Avoid a user-level `HKCU` registry value for this.